Classifiers that ran without thinking are recommended to move to Claude Sonnet 5.6, with `max_tokens` raised by about 1,024 at `low` effort. Chat and support applications take the same increase, about 1,024, but carry a different recommendation: test first, because replies can start later. The added room in each Messages API request covers thinking, which can't be disabled on Claude Sonnet 5.6, takes time and uses output tokens.